A tax-season receipt organizer shows Claude's reasoning live and stops listening to that part of the stream once the words stop coming. The saved conversations later turn out to lack a field needed to restore the reasoning.

On the Claude API, a streamed thinking block opens with an empty `thinking` string, receives `thinking_delta` events, then gets exactly one `signature_delta` before it closes:

```sse
event: content_block_delta
data: {"type":"content_block_delta","index":0,"delta":{"type":"thinking_delta","thinking":"Compare both orders, then add tax."}}

event: content_block_delta
data: {"type":"content_block_delta","index":0,"delta":{"type":"signature_delta","signature":"EqQBCgIYAhIM1gbcDa9GJwZA2b..."}}

event: content_block_stop
data: {"type":"content_block_stop","index":0}
```

The organizer missed the signature, the encrypted full thinking that the API uses to verify the block and restore the reasoning. The events can still drive the live view, but the final message should be built with the SDK's helper, so that each block keeps its signature.